Students chat with an astronomy tutor built on Claude Fable 5.1, drifting from easy constellation names to hard orbital calculations. To get deeper reasoning for the hard parts, the developer restarts the conversation with new settings, worried that a mid-chat change would throw away the cached history.

Per-message effort removes the need for a restart. It lets the developer change the effort level, which steers Claude Fable 5.1's thinking depth, partway through a conversation without invalidating the prompt cache.

A different feature matters if the tutor goes further, by handing the chat to another model or altering the conversation itself. Preserved thinking determines when Claude Fable 5.1's thinking blocks stay usable across model switches and across changes to the conversation. The developer should check those rules before building either behavior into the tutor.